Late in a sprint, a developer building an e-commerce back office finds a public repository with a ready-made folder that teaches Claude to write product listings. The author is unknown. Since the folder is mostly markdown, copying it into production feels as harmless as copying a prompt.

That folder is an Agent Skill, and Skills from untrusted sources should never be deployed without a full audit. A malicious Skill can direct Claude to run arbitrary code, access sensitive files or transmit data externally. Installing a Skill deserves the same rigor as installing software on production systems.

Before deployment, the developer works through the enterprise review checklist. That includes reading `SKILL.md` with all referenced markdown files and bundled scripts, running scripts in a sandboxed environment, checking for adversarial instructions, network calls and hardcoded credentials, and listing the tools and commands that Claude is told to run.